**How to check a log search tool name against the Rapid7 Platform MCP plugin**

Rapid7 Platform MCP, billed as "The MCP for the Rapid7 platform", is listed as a plugin in the Claude marketplace on claude.com. According to its listing, it gives an AI product a connection to the user's Rapid7 data by way of the secure MCP gateway. Several of its tool identifiers differ by only a word or a letter, so these steps help confirm that a name is written correctly.

**Step 1: Read the prefix.** The prefix is the part before the dot. A log search tool begins with `mcplogsearch`. An identifier beginning with `mcpidrcore` belongs to the plugin's other group, which holds four of the ten listed tools.

**Step 2: Read the stem.** After the dot, every log search name starts with `mcp_log_search_`. The prefix has no underscores, and the stem does.

**Step 3: Match the whole identifier.** Six are listed:

```
mcplogsearch.mcp_log_search_inspect_log
mcplogsearch.mcp_log_search_list_logs
mcplogsearch.mcp_log_search_list_pcqs
mcplogsearch.mcp_log_search_query_logs_poll
mcplogsearch.mcp_log_search_query_logs_start
mcplogsearch.mcp_log_search_query_pcq
```

**Step 4: Check singular and plural.** The `inspect` tool ends in the singular `log`, while `list_logs` is plural. Likewise `list_pcqs` has a final "s" and `query_pcq` has none.

**Step 5: Check the final word.** Two tools share the segment `query_logs` and differ only in their endings, `_poll` and `_start`. The third `query` tool, `query_pcq`, has neither ending.

Suppose someone remembers only that a tool's name contains both "query" and "start". Step 5 narrows the choice to one entry, `mcplogsearch.mcp_log_search_query_logs_start`.